Priya is building a terminal dashboard for a small logistics team, and her loop over an agent's output assumed that every item was a chat reply. It breaks on items that aren't replies.

In the TypeScript Agent SDK (`@anthropic-ai/claude-agent-sdk`), the items come from `SDKMessage`, the union type of all messages a query can return. Her code should check which member it has received before reading any fields. The members include:

- Conversation and session messages: `SDKAssistantMessage`, `SDKUserMessage`, `SDKResultMessage`, `SDKSystemMessage`, `SDKPartialAssistantMessage`, `SDKCompactBoundaryMessage`
- Hook messages: `SDKHookStartedMessage`, `SDKHookProgressMessage`, `SDKHookResponseMessage`
- Task messages: `SDKTaskStartedMessage`, `SDKTaskProgressMessage`, `SDKTaskUpdatedMessage`, `SDKTaskNotificationMessage`
- Others such as `SDKRateLimitEvent`, `SDKAPIRetryMessage` and `SDKPermissionDeniedMessage`

To show only replies, she filters on the assistant type:

```typescript
import { query } from "@anthropic-ai/claude-agent-sdk";

for await (const message of query({ prompt: "Hello" })) {
  if (message.type === "assistant") {
    console.log(message.message.content);
  }
}
```